"The enterprise guide to securing coding agents," published by Anthropic with the date November 23, 2026, identifies four agentic risks: leaked credentials and privilege abuse, unvetted dependencies and extensions, data exfiltration, and prompt injection. It pairs prompt injection with insider risk. Organizations handle insider risk today with social engineering awareness training, verification and reporting paths. With an agent, the guide says, the check moves to the tool call and the network boundary.